**We route across several Claude models. Same single-call setting everywhere?**

Experienced with the Claude API, but unsure here: each step of my workflow should yield one tool call. Can I hardcode one `tool_choice` for every model?

**Answer:** Only if they all support forced tool use. Setting `disable_parallel_tool_use` to `true` with a `tool_choice` type of `any` or `tool` makes Claude call exactly one tool:

```json
{"type": "any", "disable_parallel_tool_use": true}
```

Models without forced tool use return a 400 error for both of those types. For them, fall back to:

```json
{"type": "auto", "disable_parallel_tool_use": true}
```

The fallback is a weaker guarantee. It allows at most one tool call, and Claude may reply in plain text with no call at all, so your workflow needs a branch for that outcome on those models.